`team_chat:write:message_files` is the granular OAuth scope for the Zoom Team Chat endpoint Send a chat file. It is distinct from `team_chat:write:files`, which belongs to Upload a chat file. The remaining two file endpoints use the singular resource name: `team_chat:read:file` for Get file info and `team_chat:delete:file` for Delete a chat file. All four scopes have an `:admin` variant. They are listed in the Chat Files table of `granular-scopes.md` in the Zoom plugin of Anthropic's `knowledge-work-plugins` repository.